# Troubleshooting rejected requests: Claude Managed Agents on Amazon Bedrock

These entries cover the beta endpoint `POST /anthropic/v1/agents` on Amazon Bedrock and the sessions created from its agents.

**Creation fails with a 400 error and the body has no role.** Amazon Bedrock requires `execution_identity`, written as `{"type": "aws_role", "role_arn": "<role ARN>"}`. A missing role and an empty role are both refused. Check how the caller signs in as well: sending a role is possible only for a caller signed in as an IAM role, so any other caller cannot create agents.

**Creation fails with a 400 error on `model`.** Three forms are refused: a Claude model name such as `claude-sonnet-5-5`, an ID without a geography prefix such as `anthropic.claude-sonnet-5-5`, and an inference profile ARN. Send an inference profile ID such as `us.anthropic.claude-sonnet-5-5`.

**Creation fails with a 400 error on `multiagent`.** The only orchestration type that Amazon Bedrock supports is `coordinator`, in which a session's primary thread spawns session threads that each run an agent from the `agents` roster. Set `"type": "coordinator"`.

**An MCP server is rejected.** Each entry in `mcp_servers` needs an `mcp_toolset` in `tools` that references it, and unreferenced servers are rejected. Confirm also that the array has no more than 20 entries and no repeated names.

**Session creation returns 400, or the sandbox reports `s3_mount_error` at every start.** When the agent has an `s3_mount` skill entry (an S3 folder of skills mounted into the sandbox), the session's `environment_id` must name an AgentCore Runtime on platform version V2, or an endpoint of one. That runtime's image must be able to mount S3 folders. If these conditions are not met, either the create-session request fails with a 400 error or each sandbox start fails with `s3_mount_error`.